**Which headers does the thread event stream for Claude Managed Agents accept?**

The beta Stream Session Thread Events endpoint (`GET /v1/sessions/{session_id}/threads/{thread_id}/stream`) defines three headers, each marked optional:

- `anthropic-version`, a string
- `anthropic-beta`, an array of `AnthropicBeta` values
- `anthropic-workspace-id`, a string

A typical request to the Claude API sends the first two, plus an `Authorization` header with the API key:

```bash
curl https://api.anthropic.com/v1/sessions/$SESSION_ID/threads/$THREAD_ID/stream \
    -H 'anthropic-version: 2026-10-21' \
    -H 'anthropic-beta: managed-agents-2026-04-01' \
    -H "Authorization: Bearer $ANTHROPIC_API_KEY"
```

The example request for Claude Platform on AWS also includes the third, written as `-H "anthropic-workspace-id: $ANTHROPIC_AWS_WORKSPACE_ID"`.